Reading and replacing are the two things code can do with the GitHub repository lists of a Claude Tag Bundle. In the Python SDK, the read looks like this:

```python
import anthropic

client = anthropic.Anthropic()

result = client.beta.organization.claude_tag.bundles.repositories.retrieve(
    "capp_011CZkZjLP1cWxj5EtMmdgbq"
)
```

Calling `update` on the same path does the replacing. These correspond to get and update, the operations of the Bundle repositories endpoints. Both belong to the Claude Tag API, a beta that requires a Claude Enterprise organization.